Extended output (beta, header `output-300k-2026-03-24`) on the Message Batches API produces responses long enough to affect scheduling. One 300,000-token response can need more than an hour to generate, so a developer should plan batches with the 24-hour processing window in mind. Billing follows the usual rule: standard batch pricing covers extended output requests.